Project Glasswing showed Anthropic that progress on vulnerabilities was limited by how quickly they could be verified, disclosed, and patched. Anthropic's article "Seven security projects for defenders to start now" (December 18, 2026) placed that observation beside counts as of December 5, 2026: Claude models had surfaced 60,727 candidate vulnerabilities in open-source software, Anthropic had reported 5,279 of them to maintainers, and 1,424 had been patched.